**Growing a single agent into a coordinated system**

Sipho built a market-research assistant on Claude Managed Agents. He now coordinates several agents with his own glue code, loops through every thread to find those in a given state, and wants to configure URL sources for the tool that fetches web pages.

Two consecutive releases of the Anthropic TypeScript SDK apply. Version 0.132.0 (2026-10-07) added `url_sources` to the Managed Agents `web_fetch` tool config. Version 0.133.0 (2026-10-09) added workflows, multiagent configuration and thread status filtering to Managed Agents.

Upgrading to 0.133.0 gives Sipho everything on his list. He sets `url_sources` in the `web_fetch` config, looks at workflows and multiagent configuration as replacements for his glue code, and filters threads by status in place of his loop.